A vendor gives Fatima, a product manager, a web address for its hosted tool server and a downloadable file ending in `.mcpb`. She looks through the settings of Claude's desktop app for somewhere to enter the address or open the file, and finds neither.

Users of Claude Desktop on third-party (3P) can't add remote MCP servers from the app's settings, and they can't install desktop extension files (`.mcpb`). An administrator can provide a connector as a managed MCP server.

Two other routes remain open. A plugin that Fatima installs can still include remote servers. And a Code session can load the servers that a user defines in Claude Code's own configuration, which means `~/.claude.json`, a project's `.mcp.json`, or the `claude mcp add` command. Administrators should keep both routes in mind when deciding which servers users can reach.